**Q: I handle both hiring paperwork and vendor reviews at our company. Which Cowork plugins cover that kind of work?**

Those tasks are split between two pre-built plugins that Anthropic added to Cowork on February 24, 2026. The HR plugin supports people operations across the employee lifecycle, from drafting offer letters and building onboarding plans to writing performance reviews and running compensation analyses. The Operations plugin manages core business operations, including process documentation, vendor evaluations, change request tracking, and runbook creation. Offer letters and onboarding plans therefore belong to the HR plugin, while vendor evaluations belong to the Operations plugin.